Effort comparisons on the Claude API produce numbers: output tokens, thinking tokens and time for each effort level, effort being the setting for how many tokens Claude spends on a response. Those numbers are only part of the evaluation. Developers should read the answers that each level returns as well. They should also replace Anthropic's sample prompt, a question about splitting a monolith into microservices, with real requests taken from their own app.